Lazy consensus, as described in SEP-2149 (the Model Context Protocol group governance SEP created 2025-01-15, now Final), has two safeguards besides its speed. It documents decisions through an announcement/deadline structure, so each decision made this way is on record. It also preserves blocking rights for substantive concerns, so a decision can still be stopped when there is a real objection. SEP-2149 lists both properties among its reasons for making lazy consensus the default in MCP groups.